Section names in the new Claude Organization settings menu, which Team and Enterprise plans are getting, work as controls. Selecting a name such as Spend or People shows the pages grouped under it. The list is limited to what the person already had: everyone sees only the pages that were available to them before the menu changed, so the new layout adds no access.